A door into something larger than any single negotiation is how one worker organization views the AI tool it offers to nannies, house cleaners and home care workers. Winning one raise or one day off is, in that view, not the whole aim. The organization is the National Domestic Workers Alliance, and Anthropic's customer case study attributes this outlook to it. The tool in question is Ask Aya, which the alliance built on Claude to support domestic workers facing a hard workplace moment alone.